Three developers share one settings file but see different things when they start an interactive Claude Code session. One gets no notice, one gets a long message on stderr, and one gets a short line under the startup banner.

Their shared file contains `Bash(git -C * status *)`, a `Bash` allow rule with a wildcard before the rest of the command, and their Claude Code versions differ. Before v2.1.246, Claude Code accepted such rules without a warning. Before v2.1.305, an interactive session printed the full warning on stderr instead of showing a row. From v2.1.305, the row appears below the banner and the full warning goes to the debug log:

```text
⚠ Allow rule Bash(git -C * status *) allows any option at its * · use an exact value
```

Rewriting the rule as `Bash(git status *)` fixes it.